A sales enablement manager notices that outreach from her newer reps reads nothing like the emails of the veterans, and she wants to understand why. The README of Tribe AI's Brand Voice plugin for Claude Cowork offers an explanation. It argues that the knowledge making a company recognizable "rarely lives anywhere useful": it is in a deck from 2022, a Confluence page nobody has updated since the last rebrand, and the instincts of a few senior people who have been there long enough to just know. According to the README, this is exactly what gets lost when sales reps generate outreach with AI and new hires produce content in their first week. Tribe AI presents the plugin, which gathers those materials into guidelines, as its response.